Victor, an IT lead at a water authority, is about to change a rule that will shift a manager from the Operations organization to Planning in Claude for Government. The manager asks what she'll lose.

When a routing rule moves a person, their active sessions end. The manager gives up her seat and role in Operations. She joins Planning as a User, or in the role that Planning's group mappings give her, and she is reseated according to Planning's available seats. Her account itself is kept.

One thing doesn't change automatically: the move doesn't revoke admin API keys she created. Victor should not treat the move as a way of retiring those keys. Before saving the rule, he can tell her to expect her sessions to end, and he can check Planning's available seats and group mappings.